# Self-test: the five Anthropic-schema client tools

An Anthropic-schema client tool in the Claude API is one whose schema Anthropic publishes and trains Claude on, while your application runs each call and sends back the `tool_result`. Name the tool that fits each scenario, then check the answers.

**Scenarios**

1. A study assistant should recall on Friday what a learner covered in Monday's conversation.
2. A build helper runs a series of shell commands, and later commands depend on the state that earlier ones left.
3. A coding helper needs to open a source file, find a bug and change the faulty lines.
4. An automation must see a desktop application and operate it by clicking and typing.
5. An agent has to move between webpages, read them and interact with them in a browser environment that you supply.

**Answers**

1. The memory tool. Claude stores information and retrieves it across conversations, using files under your control.
2. The bash tool. Its shell session is persistent and maintains state.
3. The text editor tool. It views and modifies text files for debugging, fixing and improving code.
4. The computer use tool. It takes screenshots and controls the mouse and keyboard in a desktop environment.
5. The browser use tool. It navigates, reads and interacts with webpages in your own browser environment.

**Follow-up question:** which of the five does Anthropic execute for you?

None of them. For every client tool, Claude responds with `stop_reason: "tool_use"` and one or more `tool_use` blocks, and your code performs the operation. Execution on Anthropic's infrastructure is the property of server tools such as `web_search`, `web_fetch`, `code_execution` and `tool_search`.